# Life of a Virtual Camera Object: A Timeline

The `VideoSource` class in the Zoom plugin's "Send Raw Video" example, found in Anthropic's knowledge-work-plugins repository, implements `IZoomVideoSDKVideoSource` from the Zoom Video SDK for Windows. Its state changes at these moments.

**Construction.** The sender pointer is `nullptr`, the `std::atomic<bool>` sending flag is false, and the settings default to 1280x720 at 30 fps.

**`onInitialize`.** The SDK supplies an `IZoomVideoSDKVideoSender*`, an `IVideoSDKVector<VideoSourceCapability>*` of supported capabilities, and a suggested `VideoSourceCapability&`. The object keeps the sender and swaps its defaults for the suggested `width`, `height` and `frame`, the last being the frame rate.

**`onStartSend`.** The flag turns true and a `std::thread` begins running `SendLoop`.

**While sending.** Before its first pass, `SendLoop` computes how long each frame may take:

```cpp
auto frameInterval = std::chrono::milliseconds(1000 / m_fps);
```

It then repeats under the condition `while (m_sending && m_sender)`. Every pass measures its own duration with `std::chrono::steady_clock` and calls `std::this_thread::sleep_for` for whatever remains of the interval, skipping the sleep when nothing remains.

**`onPropertyChange`.** When this callback arrives, it brings the supported capability list and a fresh suggestion. The object copies the new width, height and frame rate into its members.

**`onStopSend`.** The flag goes false, which ends the loop, and the thread is joined.

**`onUninitialized`.** The stored sender pointer returns to `nullptr`.

**Destruction.** The destructor repeats the stop procedure, clearing the flag and joining the thread if it is still joinable.